The list of projects that get a `404` error from the Admin API project tag endpoints is not exhaustive. It names claude.ai projects protected with trusted devices, deleted projects, other organizations' projects, and projects that claude.ai creates for its own features, but requests for further projects can return `404` as well. These endpoints read and set project tags, the labels that classify Claude Enterprise usage and cost, and they are in beta for eligible organizations.